Three different things can make a podcast show-notes agent go quiet, yet the producer's screen shows the same gray dot for all of them. She can't tell whether to wait, click, or call the developer.

Claude Managed Agents (beta) gives the reason. A `session.status_idle` event means that the agent has stopped and is waiting for input, and its `stop_reason.type` holds one of these values:

| Value | Cause | Next step |
| --- | --- | --- |
| `end_turn` | The agent finished its turn, or you interrupted it. | Send a `user.message` when there is more work. |
| `requires_action` | Tool calls, such as a custom tool call or a confirmation request, need your answer. | Answer each blocking call. |
| `budget_reached` | The session's tracked list cost reached its budget. | Change or remove the budget. |

The app can map each value to its own label. Because `end_turn` also follows an interrupt, it doesn't prove that the notes are complete.